A running database is required for the backup step of a self-hosted Claude Managed Agents upgrade on Docker Compose, so most of the old stack stays up while you stop work. Only the sandboxes go down, together with the egress gateway's `cma-egress` service if you use it. From the old Compose directory, run `docker compose stop sandbox cma-egress` with the gateway, or `docker compose stop sandbox` without it.